**Our product manuals are full of screenshots. Since `content` in a `search_result` block is an array, can I mix image blocks in with the text?**

No. On the Claude API, `search_result` blocks, which deliver your own documents for Claude to cite, are text only. Images and other media aren't supported inside the `content` array. Every item there must be a text block with `type` set to `"text"` and a `text` value that is a non-empty string:

```json
"content": [
  {"type": "text", "text": "The actual content of the search result..."}
]
```

When converting a manual, include only its text in the search result, and drop any passage that comes out as an empty string.